# How to get clickable links working in a Claude Code status line

A status line script can print OSC 8 links, which are escape sequences that a terminal renders as hyperlinks, into the bar at the bottom of Claude Code. Four things decide whether a link can be clicked: the terminal, Claude Code's detection of hyperlink support, any SSH or tmux layer, and the way the script prints. Take them in order.

1. **Confirm the terminal.** iTerm2, Kitty and WezTerm support OSC 8 hyperlinks. Terminal.app does not support clickable links.

2. **Override detection if necessary.** Link text that shows up but doesn't respond to a click can mean that Claude Code failed to detect hyperlink support in the terminal. Set the `FORCE_HYPERLINK` environment variable before launching:

   ```bash
   FORCE_HYPERLINK=1 claude
   ```

   PowerShell needs the variable set in the current session first:

   ```powershell
   $env:FORCE_HYPERLINK = "1"; claude
   ```

3. **Consider SSH and tmux.** Depending on configuration, either one may strip OSC sequences from the output.

4. **Fix the print command.** When the bar contains raw characters such as `\e]8;;`, the escape sequence is being shown as literal text. Swap `echo -e` for `printf '%b'`, which handles escapes more reliably. With the link text and its escape sequences stored in a variable named `link`:

   ```bash
   # before
   echo -e "$link"
   # after
   printf '%b' "$link"
   ```

The symptom narrows the search. Visible `\e]8;;` text points to step 4, while clean text that can't be clicked points to steps 1 through 3.